Mr. Adeyemi teaches first grade. One of his students already receives Tier 2 support, and he wants to know whether adding comprehension supports to a reading lesson will fix the child's difficulty or merely help alongside other work. For grades K–2, the English language arts (ELA) reference of Anthropic's `k12-lesson-differentiation` skill notes that phonics or decoding gaps are possible, especially if the student is receiving Tier 2 support. It still considers comprehension scaffolds appropriate at this age, but as concurrent supports and not as root-cause interventions. The reasoning is that the skill treats decoding as a hard prerequisite for comprehension, which comprehension scaffolds cannot make up for. Mr. Adeyemi can keep those scaffolds in the below-level version of the lesson without counting them as the answer to a decoding gap.